**Finding silent prefix check failures in live traffic**

A request to Claude Sonnet 5.5 can succeed even though content before its thinking blocks changed and those blocks failed the prefix check. The same holds for Claude Fable 5.1, Claude Opus 5.5, and Claude Haiku 5.5. These cases can be observed on the Claude API without altering the model's input. Add the beta header `thinking-binding-controls-2026-08-01`, and don't set `prefix_mismatch_behavior`, since its values reject the request or drop the blocks. Responses then carry an extra array to log on every call: `input_transformations`.